**`tool_choice` affects one part of the prompt cache**

`tool_choice` sets whether and which tool Claude calls, and it also interacts with prompt caching on the Claude API. When its value differs from one request to the next, the cached messages are invalidated. Two other parts of the prompt keep their cache: the tool definitions and the system prompt. The same rule applies under the SDK spellings `toolChoice` (Java, PHP) and `ToolChoice` (C#, Go).